Four changes came out of what Anthropic learned, according to the company's December 10, 2026 announcement: more of the work gets finished, interruptions to the user are less frequent, integration with other Claude products goes deeper, and the user sees more of the agent's activity. Anthropic attributed these changes to the version of Claude Duet, its proactive agent, that rolled out as the product left research preview.